The typical wait and the slow tail are two separate latency targets in a Claude API application. The first is how long an ordinary task takes, and the second is the minority of tasks that run far longer. Each responds to different levers, meaning different changes that shorten a wait. When the complaint concerns the outliers, the opening step is to find out why those specific tasks are slow, and only afterward to choose a change.